Tomás is building a note-taking bot for a podcast team and wonders at what moment, and in what order, it should begin receiving sound from a call. The video-sdk/linux skill of the partner-built Zoom plugin, in the anthropics/knowledge-work-plugins repository, starts the audio subscription inside `onSessionJoin()`. That is the callback on the `IZoomVideoSDKDelegate` event class that signals the bot has joined a session in the Zoom Video SDK for Linux. The code asks the SDK object for an audio helper, an `IZoomVideoSDKAudioHelper*`, and confirms the pointer is not null. It then calls `startAudio()` first and `subscribe()` second.

```cpp
virtual void onSessionJoin() override {
    IZoomVideoSDKAudioHelper* audioHelper = video_sdk_obj->getAudioHelper();
    if (audioHelper) {
        audioHelper->startAudio();
        audioHelper->subscribe();
    }
}
```

After subscribing, Tomás handles the raw audio in delegate callbacks such as `onMixedAudioRawDataReceived`.